**Claude Code's marketplace name check runs on every catalog read**

The check for names that impersonate an official Anthropic marketplace isn't limited to the moment a plugin marketplace is added. Claude Code repeats it each time it reads the marketplace's catalog. As a result, a marketplace that was registered under an impersonating name before the check blocked it stops loading, and so do the plugins installed from it.